# The telemetry destination object in the Claude API

When `POST /v1/organizations/telemetry_destinations` succeeds, the Claude API answers with HTTP 200 and an object whose `type` is `"telemetry_destination"`. The object describes an OpenTelemetry destination, an OTLP/HTTP endpoint that receives an organization's spans. It has eleven top-level fields: `id`, `created_at`, `delivery_health`, `display_name`, `endpoint_url`, `header_names`, `state`, `traces`, `type`, `updated_at`, and `workspaces`. Three of them need a closer look.

```json
{
  "delivery_health": {
    "traces": {
      "last_error": "last_error",
      "last_error_at": "2019-12-27T18:11:19.117Z",
      "last_success_at": "2019-12-27T18:11:19.117Z"
    }
  },
  "header_names": ["string"],
  "traces": {
    "content_mode": "metadata_only",
    "enabled": true,
    "endpoint_url": "endpoint_url",
    "max_content_bytes": 0
  }
}
```

The values in this excerpt are placeholders that show the shape.

**Settings.** The top-level `traces` object is configuration. `content_mode` says what exported spans contain, with `"metadata_only"` as one value. `enabled` says whether traces are sent. `endpoint_url` is a full traces URL or `null`, and `max_content_bytes` caps the content in one span.

**Results.** A second object named `traces` sits inside `delivery_health` and reports outcomes instead of settings. It holds `last_error`, `last_error_at`, and `last_success_at`. The two error fields are `null` until a delivery first fails, and `last_success_at` is `null` until one succeeds.

**Headers.** The request headers registered for deliveries appear in `header_names`, an array of strings that holds the names alone. The values are write-only, so no response contains them.